Stopping a failure from coming back, getting the lost time into the next production report, and finding which machines hurt a plant most are three needs that go beyond naming a cause. Anthropic's Claude for Manufacturing plugin addresses them in its `breakdown-diagnosis` skill. For the first, the skill drafts a preventive maintenance (PM) interval change. For the second, it emits a downtime record. For the third, its batch mode produces a ranking of bad actors over all assets.